**Decision guide: which OpenRush tools match which SEO question**

OpenRush, a Claude marketplace plugin for search engine optimization (SEO) and competitor analysis, lists 24 tools. Its listing calls the plugin useful for four purposes. The pairings below match tools to those purposes by tool name.

*Which keywords should I target?* Finding keywords to target is the first use the listing names. The tools with "keyword" in their names are `research_keywords`, `inspect_keyword` and `compare_keyword_coverage`.

*Why does a competitor outrank me?* The listing gives this as its second use. For competitors and backlinks (links from other sites to a page), OpenRush has `discover_competitors`, `compare_keyword_coverage`, `compare_backlink_gap` and `inspect_backlinks`. Other inspection tools include `inspect_serp`, whose name refers to a search engine results page, along with `inspect_domain`, `inspect_page` and `inspect_search_visibility`. A tool named `audit_site` is also on the list.

*How is my website traffic changing over time?* Tracking traffic over time is the third use, and the tool list includes `get_website_analytics` and `get_search_performance`.

*Which campaigns are paying off?* The fourth use concerns campaigns, and the tool whose name refers to ads is `get_ad_performance`.

Two further tools carry "ai" in their names: `discover_ai_citations` and `inspect_ai_visibility`.